A system that loses its own row in a clock table is a system whose clock went unchecked, and that risk is why a shared "date-only" row is not allowed. MES production, MES downtime, historian, quality and planning export files are each listed separately, as are live connectors such as the ERP and a CMMS connector, every one with a timezone and a zone-aware flag. The rule governs the Source clocks table, part of the time configuration report that the `onboarding` skill of Anthropic's Claude for Manufacturing plugin produces.